# Worked Example: Reading a Selection Record

The supplier-bid contract in Anthropic's claude-for-manufacturing plugin includes a YAML example with made-up companies and sample data. It covers black oxide finishing for part PN-4471-B Rev 2, sourced because a quote needed it. The example shows a conforming bid with empty `fields_missing`, an off-format bid with null unit prices, a filled `fields_missing` list and `restatement_requested: true`, and finally the selection record, the entry noting the buyer's choice. An excerpt of that record:

```yaml
decision: award
awarded:
  - bid_ref: SRC-2026-10-14-PN-4471-B-BO/VEND-5120/1
    supplier_id: VEND-5120
    supplier_name: "Example Finishing"
    breaks:
      - { quantity: 50, uom: each, unit_price: 3.10, currency: USD }
      - { quantity: 200, uom: each, unit_price: 2.20, currency: USD }
    tooling_price: 0
    lead_time_production: "5 working days from receipt of parts"
    validity_until: 2026-12-21
    approval_status: approved_single_source
compared_bid_refs:
  - SRC-2026-10-14-PN-4471-B-BO/VEND-5120/1
  - SRC-2026-10-14-PN-4471-B-BO/VEND-5133/1
  - SRC-2026-10-14-PN-4471-B-BO/VEND-5141/1
not_responded: []
triggered_by: { kind: quote, inquiry_ref: EH-RFQ-0912, line_no: 1, operation: "black oxide (OUTSIDE-FINISH)" }
po_raised: false
```

Because `decision` is `award`, the `awarded` list must be present; the only other value that requires it is `split_award`. The entry shows all eight parts that each awarded item carries, from `bid_ref` to `approval_status`, with the breaks as they stood on the conforming bid.

The required `compared_bid_refs` names every bid on screen when the buyer decided. The required `not_responded` would name suppliers without a bid at that moment, and it is empty here because all of them answered.

`triggered_by` uses the quote form, with `inquiry_ref`, `line_no` and `operation`. The required object has two other forms, `{kind: supplier_caused_flag, ncr_ref}` and `{kind: direct}`.

The last line is fixed. `po_raised` is required, and the `supplier-quote-request` skill always writes `false`, because raising a purchase order is the buyer's job in the ERP, NetSuite or Infor M3.